`build-and-publish.yml` in the anthropics/claude-agent-sdk-python repository has two jobs, `publish` and `release`, that hold the publishing credentials: PyPI upload rights and the deploy key. Neither job calls Claude. The upload rights come from trusted publishing, which PyPI grants only to jobs in the `production` environment. For that reason the repository's CLAUDE.md says to keep jobs that call Claude out of `production`.